**Personal or organization namespace with a classic GitHub token**

Publishing an MCP server under your personal namespace on the MCP Registry (preview) works with a bare classic Personal Access Token, which authenticates successfully on its own. Adding `read:user` is unnecessary. Reaching an organization's namespace takes one more thing, because the registry must see your role and verify Owner status first. For a classic token, the scope that makes this possible is `read:org`.